**Matching a reachable address to its DNS service**

An address logged by a self-hosted Claude Managed Agents sandbox that refuses to start on Kubernetes may identify a DNS service. `168.63.129.16` is Azure's DNS, while `169.254.10.10` and `169.254.10.11` belong to LocalDNS on Azure Kubernetes Service (AKS). `169.254.169.253` and `fd00:ec2::253` are Amazon VPC's DNS. `169.254.169.254` is Google Cloud's DNS, and `169.254.20.10` is NodeLocal DNSCache. With `egress.mode` set to `gateway` or `closed`, all of them are probed on TCP port 53 by the sandbox's startup checks.